**Lecture notes: one Bundle, three families of events**

Today's topic is how the parts of a Claude Tag Bundle map onto Activity Feed event names. The Claude Tag API is a beta feature for Claude Enterprise organizations only, with the beta header value `experimental-claude-tag-2026-10-21`.

**Vocabulary.** The names start with `ccr_agent_` and don't use the product's words. "Agent" means a Slack channel or Slack workspace. "Proxy profile" means a Bundle. "Proxy rule" has two meanings: a domain entry, or the hosts and paths that get a Bundle credential.

**Profile family.** Edits to instructions, repositories, or plugins produce `ccr_agent_proxy_profile_updated`.

**Credential family.** Events beginning `ccr_agent_proxy_credential_` follow a credential. The updated event covers its name, hosts, or `auth`.

**Rule family.** Events beginning `ccr_agent_proxy_rule_` serve both meanings of "rule". The updated event covers a change to a domain entry, or to a credential's hosts or paths.

**Where the families overlap.** Hosts appear in both updated events, so a host change records one of each. Adding a credential and deleting one also record a credential event alongside a rule event.

| Edit | Family |
| --- | --- |
| Plugins | Profile |
| Credential name or `auth` | Credential |
| Credential paths | Rule |
| Credential hosts, add, or delete | Credential and rule |
| Domain entry | Rule |

**Telling the two kinds of rule apart.** Inspect `injected_credential_id` on `ccr_agent_proxy_rule_created`. A credential's rule holds the credential's `id` there, and a domain entry leaves it unset. For a domain entry, `rule_id` is the entry's `id` in the created, updated, and deleted events.

**What ties the families together.** They carry the Bundle's `id` in `profile_id`, with some replaced secrets as the exception.